### HTTP verb versus IAM verb for removals

*Does denying `aws-external-anthropic:Delete*` stop every HTTP `DELETE` on Claude Platform on AWS? I've been assuming it does.*

It doesn't. The wildcard matches action names, and these three `DELETE` routes use actions that begin with another verb:

```text
DELETE /v1/skills/{id}/versions/{version}
  -> UpdateSkill
DELETE /v1/organizations/external_keys/{id}
  -> DisableKey
DELETE /v1/organizations/telemetry_destinations/{id}/workspaces/{workspace_id}
  -> RemoveTelemetryDestinationWorkspace
```

To block those calls, name the actions in the deny. Denying `UpdateSkill` has a side effect, because the same action also authorizes `POST /v1/skills/{id}/versions`, which adds a version. The reverse holds for allows: granting `Delete*` alone does not authorize these three routes.